**Q: We have the FactSet MCP connected. Am I right that Anthropic's comps-analysis skill wants Claude pulling numbers from there rather than from SEC filings?**

A: Yes. The comps-analysis skill in anthropics/financial-services, which guides Claude in building comparable company analyses, sets an order of priority for data. Claude is told to check first for three MCP data sources: the S&P Kensho MCP, the FactSet MCP and the Daloopa MCP. If any of these is available, Claude is instructed to use them exclusively for financial and trading information and not to use web search. Bloomberg Terminal, SEC EDGAR filings and other institutional sources are the fallback, to be used only when those MCPs are unavailable. With FactSet connected, that fallback condition isn't met.